**Q: I own our Claude Enterprise organization and want to roll out the instrument-data-to-allotrope skill. Is there anything to switch on before I upload it?**

Two switches need checking first. As an Organization Owner on a Team or Enterprise plan, open Organization settings in Claude.ai and search for "Skills". Click the first result. There, confirm that the switch for skills is on and that the switch for code execution is on as well. Both are needed, so don't stop after the first one.

With those two enabled, you can move on to uploading the ZIP file for the skill, which converts raw laboratory instrument output into Allotrope Simple Model (ASM) JSON or flattened 2D CSVs.